Agents can coordinate without an intermediary if all of them read and write the same persistent store directly, whether that is a database, a file system or a document. A run of this kind usually starts with an initialization step that places a question or dataset in the store, and finishes once a termination condition such as a time limit or convergence threshold is satisfied. Anthropic's post on multi-agent coordination patterns names this coordinator-free design shared state.